**Three AWS routes to Claude, and the PHP class for each**

An engineer told only that "Claude runs through our AWS setup" still has a question to ask, since the Anthropic PHP SDK distinguishes three AWS routes. If the answer is Claude Platform on AWS, the code needs `Anthropic\Aws\Client`, which is available in beta. When the answer is Amazon Bedrock, it splits once more: `bedrock-runtime` leads to `Anthropic\Bedrock\Client`, and `bedrock-mantle` leads to `Anthropic\Bedrock\MantleClient`. The beta label belongs to the first of these classes.